**Short-guidance request paired with timing guidance**

The short-guidance request is a user-message line such as `(Advisor: please keep your guidance under 80 words. I need a focused starting point, not a comprehensive plan.)`, used with the beta advisor tool (`advisor_20260301`, Claude Messages API). In Anthropic's testing it made the executor model consult more often, but each consult was shorter and total cost fell. Its cost-versus-quality tradeoff is strongest when combined with timing guidance from Anthropic's suggested system prompt for coding tasks, or from the alternative Haiku block if you swapped that in.